# Test plan for an async tools integration

These cases target an application on the Claude Messages API that answers slow calls with a running result (`status: "running"`), sends a late result when the work ends, and declares the wait tool that Claude calls while idle.

**Case A: discarded response.** Simulate an empty response after the first running result of job 12, leave it out of `messages`, then finish the job. Expect the running block in the last `user` message to be replaced by the final result alone:

```json
{ "type": "tool_result", "tool_use_id": "toolu_01", "content": "Job 12: 227 passed, 1 failed: test_login" }
```

Assert that the message's remaining blocks are unchanged. An answer to a wait call must survive, since it records how that wait ended.

**Case B: secondary models.** For any request with the wait tool, a running result or a late result, check the configuration before sending. Every model in `fallbacks` and the advisor tool's `model` must support async tools, or the API returns a 400 error. Run the same check on any model that the application falls back to on the client side.

**Case C: routing.** Assert that no request with the wait tool or `status` goes to batch processing, where it would end with an `errored` result. Assert also that `compaction` is never set once `messages` has a running or late result, because the 400 error persists after all calls have ended.

**Case D: tool result clearing.** Enable `clear_tool_uses_20250919` and fill the prompt with finished async calls. Expect those calls and their results to remain. If they hold the prompt over the default `input_tokens` trigger, each new ordinary result can cause an older one to be cleared, invalidating the prompt cache every time. Repeat with `clear_at_least` set and expect clearing in larger batches.